**I assumed US-only inference just changes where the request runs. Does it touch our Priority Tier numbers at all?**

Yes, on Claude 4.6 and later models. A request with `inference_geo: "us"` draws down 1.1 tokens of Priority Tier capacity per token, on the input side and the output side alike. A request with 2,000 ordinary input tokens and 500 output tokens therefore counts as 2,200 and 550.

The cause is pricing. Burndown rates, meaning the rates at which tokens consume Priority Tier capacity, reflect the relative price of each token type. US-only inference is priced at 1.1x on Claude 4.6 and later models, so the capacity draw follows.

Priority Tier is part of the Claude API's legacy service tiers and is open only to organizations with an existing commitment.